While going through predicted structures, a graduate student finds a candidate with an excellent score. The model is very sure of itself, but it has placed the small protein on the target in an arrangement quite different from the one that was planned. He wants to know whether to keep it.

Under the honest-limits language of binder-gauntlet, the skill for de novo miniprotein binders in Anthropic's `life-sciences` repository, this design has failed the check. The wording in `references/honest-limits.md` is: "A design that is confidently predicted in a pose other than the designed one has failed this check even if its confidence is high."

The pose is the arrangement of the binder against its target. A high confidence value cannot rescue a prediction that departs from the designed pose, so the student should record this candidate as failing the check despite its score.